**What does `remote_sessions_not_enabled` mean? I only wanted to add a plugin to a Claude Tag Bundle.**

This `403` from the Claude Tag API (beta, Claude Enterprise organizations only) says that your organization isn't enabled to run Claude's sessions in the cloud. Without that, adding plugins or repositories is blocked, and so is adding or updating credentials or domain entries. The message names the kind of item involved, with the braces marking the part that varies:

```text
adding {repositories, Plugins, credentials, or domains} through the Claude Tag API is not enabled for this organization
```

Ask your Anthropic account team what your organization can change.